**`anthropic.types` imports for a typed tool loop**

`anthropic.types` supplies the parameter types that annotate the Claude Cookbook's hand-written Python zoom-tool loop. Five are imported. `MessageParam` types the conversation list, `ContentBlockParam` types the blocks of the opening user message, and `ToolResultBlockParam` types the results returned to Claude. `TextBlockParam` and `ImageBlockParam` together describe what a single zoom result may contain.

```python
from anthropic.types import (
    ContentBlockParam,
    ImageBlockParam,
    MessageParam,
    TextBlockParam,
    ToolResultBlockParam,
)
```